A craft-brewery software vendor has almost no automated tests. Its one backend developer wants to hand the job to an agent on Friday afternoon, let it read the repository, write tests, run them and fix failures by itself, and review the result that evening. She has never used Claude Platform and cannot tell which model to try first.

Claude Opus 5.6 is the model to start with for most workloads, and this job matches its design. It is built for long-running agentic coding and knowledge work, meaning tasks in which the model keeps working through many steps on its own. Autonomous coding agents that run for several hours are among its typical uses. On the Claude API, she selects it with this model ID:

```text
claude-opus-5-6
```